With ten minutes left in his lunch break, a computer science student named Diego wants to check how much he has retained about MCP (Model Context Protocol). He has been writing his own flashcards, but he would prefer a test that belongs to the course he has been taking.

The Claude Academy course "Introduction to Model Context Protocol" includes one quiz, titled "Final assessment on MCP". It is labeled "Quiz 1 of 1", so there is no other quiz to look for in the course. Its listed length is 5 minutes, which fits the time Diego has.

He reaches the quiz by moving forward from the lesson "Prompts in the client", which comes immediately before it. After the quiz, the next lesson is "MCP review".